**No place to save a local setup with variables**

Following a colleague's instructions, Beatriz tries to save a local setup with a few environment variables in the Code tab of Claude Desktop, the app's Claude Code interface. The option isn't there. On her screen, a new session shows the environment above the prompt box instead of under it.

That placement means she has the earlier layout, which has no saved local environments. She uses the local environment editor instead:

1. In the environment selector above the prompt box, hover over **Local** and click the gear icon.
2. Enter one `KEY=value` pair per line.
3. Click **Save changes**.

Variables saved there are stored encrypted on her machine, and local sessions get them. A value that Desktop sets itself, such as `API_TIMEOUT_MS`, can replace hers. To pass the variables to dev servers as well, she restarts Desktop.